**Shell commands depend on the Windows administrator prompt**

Claude loses the ability to run shell commands in tasks (work with files and tools on the device) when Claude Desktop is installed on Windows and nobody approves the administrator prompt. The user can approve it, or an administrator can do so. The installer comes from claude.com/download, and it should not be used on a device that already has Claude Desktop deployed by the organization. These rules cover the first step of single-machine setup for Claude Desktop on third-party (3P), where one device is configured in the app for third-party inference.